**Are all of Claude's built-in tools hosted by Anthropic?**

*Q: I figured "built-in" means Anthropic executes it. So memory and bash just work without anything on my side, right?*

A: Not those two. On Claude Platform, memory and bash are client tools, and your own code is what runs them. What comes built in is the schema. Anthropic publishes it and trains Claude on it, which spares you from defining one yourself. Otherwise a client tool has the same shape as a custom tool. The tools that Anthropic executes on its infrastructure are the other category, server tools, such as web search, code execution and web fetch. In practice, for bash your application operates the shell, and for memory you supply the storage.